**Is `injection_location` on an Anthropic vault credential a string, something like "header" or "body"?**

It isn't a string. In the `anthropic_beta_vault_credential` data source of the Anthropic Terraform provider (public beta), `auth.environment_variable.injection_location` is a nested attribute that says where in the outbound request the secret value is substituted, and it holds two read-only Boolean attributes. `body` reports whether the placeholder for the secret is substituted in the request body. `header` reports whether it is substituted in request header values.

```hcl
output "injected_in_headers" {
  value = data.anthropic_beta_vault_credential.example.auth.environment_variable.injection_location.header
}
```

This output reads the `header` flag from a data source instance named `example`.